Full internet access for Claude's file creation and analysis work, with only the domains on Anthropic's legal blocklist excluded, is the most flexible network level a Team or Enterprise owner can grant. It carries more risk than any other level, so a review of the security considerations should come before it is switched on. Among the network options for code execution and file creation, this one is named "All domains".